A static credential (`static_headers`) for a Claude custom connector is entered by the person who adds the connector, so the developer of the remote MCP server should tell that person what to enter. Two items belong in the developer's documentation: the name of the request header, such as `x-api-key`, and where to get the key. On Team and Enterprise plans, the reader of those instructions is an Owner, who enters the credential for everyone.